Marit works on an internal governance team and has been asking department heads to email her spreadsheets of the Claude projects their staff have set up. The lists arrive late and never match each other. She wants one authoritative inventory that she can pull herself.

The Compliance API covers this with its List projects endpoint, `GET /v1/compliance/apps/projects`. It returns project metadata, such as each project's name, creator and timestamps, and it accepts filters when she needs only part of the picture. Results come back sorted chronologically by `created_at` in ascending order, so the oldest projects appear first and the newest appear at the end. If Marit wants her inventory to lead with recent projects, she reorders the rows herself after fetching them.